The `amount` field of the Claude Enterprise Spend Limits API is nullable. An effective row is a member's entry in `GET /v1/organizations/spend_limits/effective`, showing the limit that actually applies to that member. In such a row, an `amount` of `null` means unlimited: the member has no spend limit. An `amount` of `"0"` has a very different meaning, namely that the member cannot use Claude beyond the usage included in their plan.